Modernization proposals that come with return-on-investment (ROI) analysis, produced by AI agents that scan systems proactively, mark the top of a four-level scale. That stage is also pictured as one where Claude, with no model version specified, reads legacy code, grasps its intent and automatically builds fully tested cloud-native microservices. This is how Anthropic's code modernization playbook characterizes the Optimized level of its example maturity model.